To find out who edits Claude's configuration, a developer at a wholesale flower market polls the settings every ten minutes and diffs the results. The diffs show that something moved, but never the person behind it, and a change reverted between polls leaves no trace.

Polling asks the wrong endpoint for history. The Compliance API's effective organization settings response (`GET /v1/compliance/organizations/{org_uuid}/settings`) reflects the state at read time, and nothing is snapshotted. It answers one question: what is the resolved state of this organization now?

The Activity Feed, also part of the Compliance API, covers the past. Changes to most of these settings surface there as events, so it is the place to audit who changed what and when. The coverage is most settings, not all of them. The developer can keep one settings call for the current view and build the change log from Activity Feed events.